# Design Note: Microsoft Foundry as the Provider for Claude Desktop on 3P

Claude Desktop on third-party (3P) sends model inference to a provider that the organization configures. When that provider is Microsoft Foundry, two choices made at model deployment time shape where data goes: the hosting option and the deployment type.

## Hosting option

Foundry offers Hosted on Azure and Hosted on Anthropic. In either case Anthropic operates the Claude models, acts as an independent processor for Microsoft when it handles conversation data, and applies its data use terms.

- **Hosted on Azure** runs inference in an Anthropic-operated service on Azure infrastructure. That service is not inside the customer's Azure tenant.
- **Hosted on Anthropic** sends prompts and completions to Anthropic's own infrastructure for inference.

## Storage under Hosted on Azure

Anthropic processes prompts and completions on Azure infrastructure and keeps retained content there. Retained content includes material that Anthropic's safety systems flag for Anthropic to review. Operational data with no prompts or completions in it is stored on Anthropic's systems outside Azure. Safety classifier scores, identifiers, and usage and billing data are examples.

## Deployment type

| Hosting option | Deployment type | Where inference runs |
| - | - | - |
| Hosted on Azure | Global Standard | Any available region |
| Hosted on Azure | US Data Zone Standard | Within the United States |
| Hosted on Anthropic | Global Standard (the only type offered) | Anthropic's own infrastructure |

US Data Zone Standard is therefore available only with Hosted on Azure.

## Conversation history

The app stores conversation history on the user's device. For SSH remote sessions, in which Claude Code runs on a remote host, the history is stored on that host.